`worktree.symlinkDirectories` is a Claude Code setting that avoids duplicating large directories across git worktrees. Pair it with `sparsePaths`, the list of directories to check out, under the `worktree` key in the same `.claude/settings.json`:

```json
{
  "worktree": {
    "sparsePaths": [
      ".claude",
      "packages/api",
      "packages/shared"
    ],
    "symlinkDirectories": [
      "node_modules"
    ]
  }
}
```

This configuration creates a symlink from each worktree's `node_modules/` back to the main repository's copy.